**When SSO enforcement changes for one of our domains, can I also see which identity providers the domain was pointing at right then?**

You can, from the same record. In the Claude Compliance API feed (`GET /v1/compliance/activities`), the `org_domain_sso_enforcement_updated` activity, which logs a change to a verified domain's single sign-on requirement, has an optional `idp_connection_ids` field. It is an array of strings listing the identity provider connections the domain routes to at the time of the change, with IDs shaped like "idpc_01Ab...".

The order follows when each connection was added to the domain. An empty array means the domain routes to no connection. This activity gives a single list; before-and-after lists of connections appear on `org_domain_sso_routing_updated`.